**Welcome note for an engineer joining our Claude integration team**

You will soon see the client-side fallback middleware in our SDK setup, so here is the background. When a model refuses a request, the middleware sends the request again to a model from a list that we supply. The feature is in beta.

Before you edit that list, know which models the feature covers. By family, they are:

- Haiku: claude-haiku-5-5
- Sonnet: claude-sonnet-5-6 and claude-sonnet-5-5
- Opus: claude-opus-5-6, claude-opus-5-5 and claude-opus-5
- Fable: claude-fable-5-2, claude-fable-5-1 and claude-fable-5
- Mythos: claude-mythos-5-2, claude-mythos-5-1 and claude-mythos-5

We call the Claude API today. The feature is also offered on Amazon Bedrock, Amazon Bedrock (bedrock-runtime), Claude Platform on AWS, Microsoft Foundry, and both the Anthropic managed and Google managed forms of Claude Models on Google Cloud. Its status is beta on every one of them, the Claude API included.

Two habits matter when you write a new call. First, use the beta Messages method, such as `client.beta.messages.create`. The middleware lets anything outside the beta namespace go by unchanged, so a refusal on such a call is never retried.

Second, create one state object for a conversation and hand it to every request in that conversation. The state is where the middleware keeps track of the model that answered. If you leave it off, that record doesn't exist, and each turn starts over with the first model.